A nurse links her brokerage account and student loan to Claude, agreeing on a consent screen to share investment and loan data. Then she wonders whether she can ask which funds she owns and what interest rate the loan carries.

Personal Finance, in beta for US users on Pro, Max, and Ultra plans, doesn't supply that information. For investments, loans, and cards, Claude reads balances and credit limits, not holdings, trades, rates, or terms. The consent screen belonged to Plaid, the network that connects Claude to banks, and Plaid's own screens may also ask for consent to share investment, credit, and loan data. That consent doesn't widen what Claude reads today.

She can ask Claude about the brokerage balance, how much remains on the loan, or a card's credit limit.